# Skills in Claude Code: turning a repeated prompt into a command

Some prompts get typed into Claude Code, Anthropic's coding agent, again and again with the same sequence of steps. Pre-commit checks, standup summaries, PR descriptions and release notes are typical cases. A skill captures such a multi-step prompt in a `SKILL.md` file and makes it available as a slash command. It fits when the task recurs regularly and the whole team should be able to reuse it.

Creating a skill takes a plain-language request. The pattern names the command and then lists the steps:

```
make me a /[name] skill that [steps]
```

A developer who wants a routine for preparing commits could write:

```
> make me a /ship skill that runs the tests, runs the linter, looks at git diff, and drafts a conventional-commit message — then shows me the message without committing
```

This request states where the skill should stop as well as what it should do: the message is displayed and nothing is committed. In response, Claude Code writes a `SKILL.md` file to `.claude/skills/ship/`.

Two properties follow once the file exists. The `/ship` command can be used right away, and Claude Code does not need a restart. The skill is also shared with anyone who clones the repository, which is how one developer's prompt becomes a team command.

Skills have a predecessor. Custom commands stored under the legacy `.claude/commands/` path are still supported in Claude Code, so a project that has files there can keep using them. Skills are the recommended form, however, so new reusable commands belong in `.claude/skills/`.